A subtitle might end at y=1.38" while the template's OBJECT placeholder starts at y=1.90". The 0.52" between them is reserved for a border or line, and no content should be placed there. Many PowerPoint templates have such a space, so the subtitle's end is an unreliable starting point. The better marker is the `y` position of an OBJECT placeholder in Layout 2 or a comparable content layout. Both the example and the advice come from ppt-template-creator, a skill in Anthropic's anthropics/financial-services GitHub repository.